`-y`, or `--yes`, is a `claude plugin install` flag in Claude Code that accepts the displayed install command without the `Run this command now?` prompt. That prompt appears for plugins whose marketplace entry runs an install command or sets a `headersHelper`. The flag is ignored when the command runs inside a Claude Code session, such as from the Bash tool or a hook, so pass it from your own terminal.

```bash
claude plugin install formatter@my-marketplace -y
```